**Q: My understanding is that each step in a SKILL.md should say what success looks like as well as what to run. Have I got that right?**

That matches the template recommended in Anthropic's guide to building skills for Claude. Its Instructions section is split into numbered steps, and the sample step has three parts: a clear explanation of what happens, an example command in a bash code block, and an "Expected output" line describing success.

````markdown
## Instructions

### Step 1: [First Major Step]
Clear explanation of what happens.

Example:
```bash
python scripts/fetch_data.py --project-id PROJECT_ID
```
Expected output: [describe what success looks like]
````

The bracketed text is placeholder content to replace with your own, and you add further steps as the skill needs them.